**`resources/read` and unlisted skills in the MCP Skills Extension**

`resources/read`, the Model Context Protocol (MCP) method for reading a resource, is enough to read a skill under SEP-2640, the Skills Extension proposal. A skill is a directory of files, minimally a `SKILL.md`, that gives an agent workflow instructions. Its URI can be read directly whether or not any listing includes it, and a server is not required to make its skills enumerable. SEP-2640 was created on 2026-04-23 and has Final status. It is preserved as a historical record, so protocol changes made after finalization are not reflected in it, and the current MCP specification holds the authoritative requirements.